`adspirer-social-ads-optimization` is a skill included in the Adspirer Social Ads plugin for Claude. Working through Adspirer, it finds wasted spend on Meta and TikTok and improves budget pacing. The plugin's listing says to use it for paid-social optimization recommendations and for changes that the user has approved.